A newsletter platform wants to generate subject lines for many publishers in one bulk overnight job instead of one call at a time. The developer tries to create a batch with Message Batches on the Claude API, and creation fails with 403 `permission_error`. There is no error code in the response.

The platform uses linked billing (beta), where each publisher's Claude organization pays for its requests, and Anthropic has limited the platform's organization to billing customers. An organization under that limit can't use Message Batches.

The usual advice for batches is to send the requests billed to the app's own organization, since a request in a batch can't bill a customer. A limited organization can't pay for requests itself, so that route is closed. The developer needs to send the work outside Message Batches, as requests that each publisher pays for.